A contributor adding a new SDK-defined toolset failure to the Anthropic SDK for TypeScript needs a dedicated class for it. Throwing a plain `ToolsetUsageError` or a plain `ToolError` is flagged as Important under REVIEW.md in the anthropic-sdk-typescript repository, and so is constructing the failure through a helper function. The per-failure subclasses live in `src/lib/internal/toolsets/errors.ts`.